`displayMode` is a field of the host context that tells an MCP App view its current display mode in Claude. A view is one rendered instance of the app's UI. The value is `inline` in the conversation, and it is `fullscreen` both in the side panel and in full screen, so the field can't tell those two places apart. Choose the layout from `containerDimensions`, the container's size in pixels. This TypeScript reads the field with the MCP Apps SDK, where `app` is the view's `App` instance:

```ts
const isFullscreen = app.getHostContext()?.displayMode === "fullscreen";
```